**Signs that a task needs an orchestrator**

Three questions help in choosing a workflow for a complex task built on Claude. Does the task call for several distinct approaches or points of view? Does the best way to split it change with the particular input? Is the goal to set different strategies or styles side by side? A yes points to the Claude Cookbook's orchestrator-workers pattern, where one LLM determines the subtasks for each input and delegates them to worker LLMs.